`$.store`, the saved storage that local Claude Code sessions running the same mod share, can lose a write when sessions race. A mod has two ways to make that less likely. The first is giving each item its own key, since `$.store.set` changes only the key it names. The second is calling `$.store.get` on the key again right before writing it. Re-reading lowers the risk without removing it: a write from another session that falls between the `get` and the `set` is still replaced.